An engineering VP, Alejandro, set spending caps on Claude three months ago. He now suspects that they mostly slow down his keenest users, but he has only anecdotes and no idea whether this month is worse than the last.

The chart in the "Blocked by a spend limit" section of Organization settings > Usage, built for usage-based Claude Enterprise plans, answers this. It shows time at limit per active seat this month, both for all members and for power users, defined as the top 10% by spend. The current month is plotted against prior months, with a forecast of where it is headed. The view also calls out which group or limit type accounts for the most time at limit. From that, Alejandro can tell where limits work as intended and where his most engaged users may need more headroom, then adjust limits on the same page.